**How the Research Desk's weekly memo run begins**

The Research Desk is workshop sample code for Claude Managed Agents, published in Anthropic's GitHub repository anthropics/cwc-workshops. It builds an equity research desk that reads SEC filings, and its README notes that the code is not maintained and is not accepting contributions. The task prompt for the desk's scheduled weekly memo is the file `research-desk/prompts/memo_task.md`. These are the preparations it calls for before any filing is checked.

**Fill the two placeholders.** The prompt is a template. `{watchlist}` stands for the companies the memo follows, and `{edgar_identity}` stands for the identity used for EDGAR, the SEC's filing system. The opening line shows the first placeholder in place:

```
You are running the desk's scheduled weekly memo. Watchlist: {watchlist}.
```

**Set up EDGAR access.** The agent's first numbered instruction is to export the identity as an environment variable:

```
export EDGAR_IDENTITY="{edgar_identity}"
```

The same step tells the agent to use the `edgartools` package "as documented in your edgartools skill." According to the README, `edgartools` is the only Python in the system and runs inside the agents' sandbox.

**Read the desk memory.** The second instruction sends the agent to `/companies/` in the desk memory, the shared store where the desk keeps what it has learned. The agent is to find out two things there: what the desk already knows, and which filing each company note covers. Only after this reading does the prompt move on to looking for new filings.